**Why Cowork keeps asking about the same file**

If Cowork requests permission again whenever you open an `.xls` spreadsheet, the file format is the reason. The same happens with `.docm` and `.odt` files: these are Microsoft Office or OpenDocument formats able to hold macros, and they trigger a prompt on every open. Files of other kinds prompt no more than once in a task, when you first open them in another app.